**Troubleshooting: the agent seems silent during a long script**

*Applies to Claude Managed Agents sessions with async tools (beta, header `managed-agents-2026-04-01`).*

**Symptom: the agent started a script and no text arrived.**
Text written in the same response as a script or a wait might have no `agent.message` event, so your client might have nothing to display. Send a `user.message` that asks for a report. Asking makes a report more likely while scripts are open, but it doesn't guarantee one.

**Symptom: I sent a message and the reply is slow.**
The agent has two options with a message that arrives while scripts run: read it and respond before they end, or read it later. Its answer might wait until one of the scripts gives output. A delay alone doesn't show that the message was lost.

**Symptom: the agent doesn't know how far my custom tool has progressed.**
A custom tool is one whose calls your own code answers. Each call has exactly one result, which leaves the tool no way to send progress while it runs. Put the update in a message. The session's primary thread is the reader of that message, and this holds even when a subagent made the call.

**Symptom: my system message applied before the agent saw the output.**
When a `system.message` travels with a call's result, it can take effect before the agent reads the output of the script. Don't write that system message on the assumption that the agent has already seen what the script produced.